# Code review: progress indicator added to a Claude Sonnet 5 agent's prompt

**Change under review.** The patch builds a short line such as "issue 7 of 20" for every Messages API request and prepends it to the system prompt. The agent uses prompt caching, which reads a repeated prompt prefix from the cache when that prefix is unchanged.

**Blocking: the line is in the wrong place.** Text that varies at the very start of the system prompt leaves no stable prefix to read. Anthropic measured this layout on August 18, 2026, with Claude Sonnet 5, the 5-minute cache, a 25-token status line and a 20-issue triage job. Three runs cost between $4.12 and $4.47 USD, averaging $4.24 USD, with zero cache reads. Turning caching off would have been cheaper.

**Requested fix.** Append the line to the end of the newest user turn, after the last cache breakpoint (the marker that ends the cached portion). With that placement the same job averaged $0.59 USD, ranging from $0.55 to $0.61 USD. A later repeat of both configurations gave $4.28 USD for the front of the system prompt and $0.61 USD for the user turn.

**Verification.** Compute cache reads as a share of prompt tokens from the `usage` fields before merging. For a rough reference, the long variant of Anthropic's triage agent, tested on Claude Sonnet 5 with the 5-minute cache in August 2026, read 91% from the cache when nothing changed. Switching effort and adding a tool mid-session lowered that to 85%, and making those edits on the request that triggered compaction (conversation summarization) gave 86%. Making them on the first request after compaction kept 91%.